The `headers` property of a `remotes` entry in an MCP Registry `server.json` is an array, and each element is an object that describes an HTTP header for Model Context Protocol (MCP) clients to send. The example header below has four fields: `name`, `description`, `isRequired` and `isSecret`. Although it declares only one header, the object is still wrapped in square brackets. The Registry is in preview, so breaking changes may occur before general availability.

```json
"headers": [
  {
    "name": "X-API-Key",
    "description": "API key for authentication",
    "isRequired": true,
    "isSecret": true
  }
]
```